`GET /v1/memory_stores/{memory_store_id}/memories` returns the memories, meaning the path-addressed text documents, in a Claude Managed Agents memory store (beta). Its behavior is identical under the `agent-memory-2026-07-22` and `managed-agents-2026-04-01` beta headers. With either one, results arrive in a stable order defined by the server, and `path_prefix` and `depth` apply in the same way. Send one header, because combining both on a memory store request returns a `400` error.